**Q: I administer our internal Maven mirror and have to preload whatever teams might need to reach Claude through a cloud provider. Can someone list the coordinates?**

The Anthropic Java SDK has five cloud platform artifacts, and each uses the group ID `com.anthropic`:

| Artifact | Platform | Note |
|---|---|---|
| `anthropic-java-foundry` | Microsoft Foundry | |
| `anthropic-java-vertex` | Claude Models on Google Cloud (Google managed) | |
| `anthropic-java-google-cloud` | Claude Models on Google Cloud (Anthropic managed) | Beta |
| `anthropic-java-bedrock` | Amazon Bedrock | |
| `anthropic-java-aws` | Claude Platform on AWS | Beta |

Mirror the base `anthropic-java` artifact too. Teams install a platform artifact alongside it, not in place of it, and should use the same version for both.